**Q: I've run CI for years, and every repo's toolchain is different. How does CircleCI's Chunk agent get a working environment, and what does Claude see when something breaks?**

Chunk, CircleCI's Claude-powered maintenance agent, relies on something customers have already written: their CI configuration, which describes their build environment. From that description, Chunk can spin up the environment as a sandbox, so Claude has access to the right dependencies and tools. The context Claude gets depends on the kind of task. For a build failure, it receives the logs. For tests, it receives the results from previous runs. Claude then generates a fix, which CircleCI pipelines validate.